**Can I fix missing folders by widening the list afterward?**

*Our Claude Desktop migration to Claude Enterprise dropped several folders because my `allowedWorkspaceFolders` list was too narrow. Did the files get deleted? And if I loosen or delete the list now, will the folders reconnect by themselves?*

The files weren't touched; they remain in the same locations on the computer. The folders won't reconnect, though. Editing the list or removing it after the migration doesn't restore any folder that was left out. Each affected user needs to attach those folders again.

Because a later change can't undo this, review the list before you make the configuration change that starts the migration.